To give everyone on a team the same monthly spending ceiling in Claude Enterprise, an admin opens Organization settings, goes to Usage, and selects By group/tier. There the admin enters a dollar figure for the group or picks "Unlimited." The value chosen is the group spend limit, and it applies to each member of the group separately. Any org-wide limit remains the hard ceiling above it.